**Q: In the roadmap-update skill's ICE score, the E is effort and you divide by it, same as RICE. Right?**

Not quite. In the roadmap-update skill of Anthropic's Product Management plugin, the E in ICE is Ease, the inverse of effort, so a higher number means easier to implement. It is multiplied:

```
ICE Score = Impact x Confidence x Ease
```

Each item is scored 1-10 on all three dimensions. Impact is how much the item will move the target metric, and Confidence is how confident you are in that impact estimate. The skill presents ICE as simpler than RICE, which is (Reach x Impact x Confidence) / Effort, and recommends it for quick prioritization of a feature backlog, for early-stage products, or when there is not enough data for RICE.